Lifecycle hooks such as `checkout` and `post-session` are executables that a Claude Code self-hosted runner runs around a session (public beta, Team and Enterprise plans). Any credential such a hook gives to git should be regarded as one the session can obtain. Git in the hook reads configuration files that a session can write, so the credential isn't isolated from the session. Mint it narrowly: a credential for a rescue-branch push should be able to do no more than that push.